# Questions and Answers: Claude and the ChEMBL Database

**What is the ChEMBL Database?**
According to its entry in the Claude marketplace, it is "a manually curated resource of bioactive drug-like compounds with quantitative binding and functional data against biological targets." The subject matter is compounds that are bioactive and drug-like, and the curation is manual.

**What kind of data accompanies the compounds?**
The data is quantitative. It covers binding and function, in each case against biological targets.

**How does Claude get access to this database?**
Access comes through the ChEMBL Connector.

**Under what name does the connector appear in the Claude marketplace?**
Its entry is titled simply "ChEMBL". The fuller name, ChEMBL Connector, appears in the entry's description, and the entry carries an "Add to Claude" link.

**How many tools does the ChEMBL Connector provide?**
There are six: three whose names end in `_search` and three whose names start with `get_`.

**Which tools have "search" in their names?**
Those are `compound_search`, `drug_search` and `target_search`. Compounds and drugs each have a separately named search tool, and the third is named for targets.

**What are the remaining three called?**
They are `get_admet`, `get_bioactivity` and `get_mechanism`. Like the search tools, they are written in lowercase with an underscore between the two words.

**Are the connector and the database the same thing?**
No. The ChEMBL Database is the curated resource of compounds and data, while the ChEMBL Connector is the means by which Claude reaches it.